**Design note: recovering from temporary failures in Claude Code 2.1.274**

Four changes in Claude Code 2.1.274 (September 17, 2026) replaced a hard stop with a retry, a skip or a continuation. Each has its own boundary.

| Where | Trigger | Behavior from 2.1.274 |
|---|---|---|
| Claude apps gateway | First Postgres connection fails | Up to three tries before exiting |
| Routines in Claude Code on the web | Owner's GitHub connection is missing | Run skipped, retried for up to 72 hours |
| Self-hosted runners | Git host refuses a read-only repository at the access check | Repository skipped, session starts |
| VS Code extension | Window reload interrupts a step | Step continues, labeled in the chat |

The gateway's retries meant that a database reachable a few seconds late no longer failed the boot. For slower connections, the release added `store.connect_timeout_seconds` to lengthen the 5-second default, and the unreachable-database error began naming `store.postgres_url` and the configured timeout.

Routines had been switched off at the first failed GitHub check. The 72-hour window replaced that. A paused subscription is a different case: the on-hold notice dropped its promise of an automatic resume and began telling the user to turn the routine back on.

On self-hosted runners, a refused repository had failed the whole session start. The skip was described for read-only repositories refused at the access check.

In VS Code, continuation can be turned off with the Claude Code: Continue After Reload setting. The extension also gained `claudeCode.lockEditorGroups`, a setting that stops Claude from locking the editor groups it opens in.